Every time her firm wins a new fund, an operations manager finds herself hiring more people to type in figures, and she asks whether other administrators have hit the same wall. Alter Domus, a private markets fund administrator, did before it adopted Claude. Anthropic's case study describes its growth as held back by manual processing. Each capital call, distribution and quarterly valuation arrived as a document that someone read, keyed and checked before anything could move, and every new fund brought more of them. Finding answers was slow as well. Policies, procedures and client guidance sat across different systems, funds and jurisdictions, so specialists spent longer finding the right answer than acting on it. The company responded by building an AI platform on Claude and Amazon Bedrock.